**How to get a Claude Managed Agents agent to start workflow runs at the right time**

Claude Managed Agents (beta, header `managed-agents-2026-04-01`) supports dynamic workflows: the agent writes a program that runs many agents in the background, and each execution is a workflow run. The feature needs the `multiagent_20261001` type, which Amazon Bedrock doesn't offer.

**1. Draw the line in the system prompt.** Enabling `workflows` makes runs possible, but the agent determines when to start one. Name the tasks in your domain that call for a run and the small ones the agent should handle alone. In the Python SDK, with `client` as your API client:

```python
agent = client.beta.agents.create(
    name="Contract Reviewer",
    model="claude-opus-5-6",
    system="You review contracts. When you're asked to review more than a few contracts, start a workflow run that reads them in parallel and combines the findings. Review one or two contracts yourself, without a run.",
    multiagent={"type": "multiagent_20261001", "workflows": {"type": "enabled"}},
)
```

The small-task clause matters because every agent in a run uses tokens.

**2. Shape the run.** Further instructions can cover:

- Splitting: one agent per contract, a second agent reviewing every contract, and anything that fails review redone and reviewed again.
- Failures: one failed agent must not fail the run; list that contract as not covered and report it at the end.
- Time: "Give the run a one-hour time limit."

**3. Ask for a plan if you want one.** You can tell the agent to describe the phases and how many agents each runs, then wait for your go-ahead. Nothing enforces that request, since no approval step exists before a run starts.

**4. Start the work.** Create a session as you would with any agent and describe the job in a `user.message`. That message can also ask for a run outright.